# A tour of the pagination types in the Anthropic Java SDK

Four types do the work when Java code lists Message Batches through the Claude API. Pagination means that results come back in pages, each needing to be fetched.

**`MessageBatch`** is the item: one batch in the listing.

**`BatchListPage`** is what the synchronous call `client.messages().batches().list()` returns. It serves two styles of code. For direct control it has `items()`, which holds the current page's results, `hasNextPage()`, which reports whether more exist, and `nextPage()`, which fetches the following page. For code with no interest in page boundaries it has `autoPager()`, which requests further pages as they are needed:

```java
BatchListPage page = client.messages().batches().list();

for (MessageBatch batch : page.autoPager()) {
    IO.println(batch);
}
```

The same pager can be consumed as a Java Stream: `page.autoPager().stream().limit(50).forEach(batch -> IO.println(batch))`.

**`BatchListPageAsync`** is the counterpart on the asynchronous client. It arrives wrapped in a future, since `client.async().messages().batches().list()` returns `CompletableFuture<BatchListPageAsync>`.

**`AsyncStreamResponse`** is the result of calling `autoPager()` on that asynchronous page. Items are delivered to a callback registered with `subscribe`:

```java
CompletableFuture<BatchListPageAsync> pageFuture = client.async().messages().batches().list();

pageFuture.thenAccept(page -> page.autoPager().subscribe(batch -> {
    IO.println(batch);
}));
```

Its nested interface `AsyncStreamResponse.Handler<>` adds outcome reporting: `onNext(MessageBatch batch)` receives each item, and `onComplete(Optional<Throwable> error)` signals the end, with `error.isPresent()` indicating failure. Code written around futures can instead chain `.onCompleteFuture().whenComplete((unused, error) -> { ... })` after `subscribe(...)` and test `error != null`.

`IO.println` is JDK 25 style; `System.out.println` replaces it on earlier versions back to Java 8.